Clicking through the Claude Console, the operator of a ski-resort concierge bot can't find where to cap how much conversation text each traced step exports.

That cap is the content limit of an OpenTelemetry destination, the place that receives the Claude API's spans (the steps of a trace). It is set while adding the destination:

1. Set **Span content** to **Full content**, the mode that includes prompts and responses.
2. Open **Advanced** in the **Traces** section.
3. Set **Maximum content size in MB**.

The default is 0.75 MB per span. If she selects a partner platform, such as Datadog or Honeycomb, as the **Provider**, the Console sets a limit that the platform accepts. She can raise or remove the limit for a platform that takes larger payloads, or lower it when the platform or a proxy rejects large requests.